Exposure under §43(a)(1)(B) or Rule 11 is the risk that Anthropic's ip-legal plugin attaches to a cease-and-desist letter claiming too much, since it treats an overbroad letter as evidence of bad faith. Its example is a mark registered in one class while the accused use is in another. Claude is told to state that difference in the letter instead of implying that one registration reaches both classes. The instruction is the "No overbroad assertions" rule of the plugin's `cease-desist` skill in the claude-for-legal repository.